`apply-poptin-email-template` is a skill included in the Email Campaigns - Automations.app plugin on the Claude marketplace. It performs three steps with a Poptin email template: finding it, previewing it, and attaching it to a campaign. The template can come from the Poptin gallery or be a saved one. According to the skill's description, it does this without discarding HTML that has already been edited.